# Trying a different direction without altering the original session

Suppose an agent conversation has reached a decision point and you want to explore an alternative approach while keeping the existing session exactly as it is. The TypeScript Agent SDK supports this by duplicating the transcript into a separate, new session, where the conversation can then diverge. The function that makes the copy is `forkSession()`; give it the UUID of the original session and, if needed, a `ForkSessionOptions` object.

```typescript
import { listSessions, forkSession } from "@anthropic-ai/claude-agent-sdk";

const [latest] = await listSessions({ dir: "/path/to/project", limit: 1 });

if (latest) {
  const fork = await forkSession(latest.sessionId);
  console.log(fork.sessionId);
}
```